**Q: Since Scholar Sidekick handles batches, I can hand every one of its tools a list of 40 DOIs at once, right?**

Only half of them. In Scholar Sidekick, an MCP plugin in the Claude marketplace, batch input applies to the resolve, format and export tools: `resolveIdentifier`, `formatCitation` and `exportCitation`. Each of these accepts a single identifier or a batch in which the identifiers are separated by commas or newlines.

The three checks work differently. `checkRetraction`, `checkOpenAccess` and `verifyCitation` are single-citation checks. A list of DOIs can therefore be resolved, formatted and exported as a batch, while retraction status, open-access status and title verification are checked one citation at a time.